A finance student preparing for an interview wanted to know what kind of company she was applying to and how much of its work was software. The company was Optiver, a global technology- and research-driven trading firm. Optiver was founded in 1986 on the floor of the European Options Exchange in Amsterdam, and it provides liquidity across more than 100 exchanges with its own capital. Anthropic's customer case study on Optiver gives the scale of the technical work: 2,000 people write code across engineering, trading and research in APAC, the US and EMEA. Together they develop the models, systems and strategies behind more than 10 million trades a day. The case study lists Claude Code as the product Optiver uses, with teams building with Claude on work from exchange connectivity to backtest optimization.